**I'm new to administering Claude Code. Does it matter how my developers sign in, or will everyone get our server-managed settings?**

It matters. Claude Code fetches server-managed settings only when it can connect to `api.anthropic.com` and the session uses an eligible credential:

* a Team or Enterprise OAuth login
* an OAuth token provided in `CLAUDE_CODE_OAUTH_TOKEN`
* an API key configured directly
* a `user_oauth` Anthropic profile, on Claude Code v2.1.257 or later, as long as the profile's `base_url` doesn't point somewhere other than the Anthropic API

Two credential types never start the fetch: keys that an `apiKeyHelper` script returns, and Workload Identity Federation credentials. The settings a session receives are those of the organization owning its credential.